Matching a plain-language request to the correct WorkOS operation is something Claude can handle itself, which is useful when 300+ operations span the WorkOS platform. It first lists which operations are supported and what inputs they accept, then selects the one that fits what the user asked for. This discovery step is a feature of the official WorkOS connector for Claude.